macOS, Windows, and Linux (beta) devices can all take part, provided each one runs the latest Claude Desktop release and its network lets it reach the required hosts. Both checks belong before the first sign-in, as part of preparing devices for the Enterprise Admin Console, the browser-based service where Anthropic hosts an organization's Claude Desktop 3P settings.